An engineer has patched a data-analysis agent on Claude Opus 5.5 so that it stops rewriting history. A test run shows no lost reasoning, but he cannot tell whether the fix worked or the test never checked anything.

Preserved thinking is the Claude API check that ties each `thinking` block to the conversation before it. The Python 3 script `drop_block_probe.py`, from the `/claude-api preserved-thinking-migration` workflow, gets evidence from the API itself. It replays a captured conversation with the preserved-thinking controls turned on and records what the API dropped and why, per turn and per conversation.

His doubt about the test is answered by `--self-test`. That option is a three-request proof that the check is running, and it exits non-zero when the check is not. Running it first tells him whether a clean replay means anything. The probe's live modes need credentials, which it never prints.